`bypassPermissions` mode, which disables most of Claude Code's permission prompts and safety checks, also reaches browser actions. Claude in Chrome actions can skip safety checks and permission prompts in this mode. Actions in the Desktop Browser pane can skip them too, but only on Claude Code v2.1.345 or later. The mode is meant solely for isolated environments like containers and VMs.